**Q: Our on-call engineers get paged and start from nothing. Could Claude Code begin digging the moment an alert fires?**

Yes, with an API trigger on a Claude Code cloud scheduled task (formerly a routine, in research preview). Have your monitoring tool call the task's API endpoint, an HTTP POST with a bearer token, when an error threshold is crossed, and pass the alert body as `text`.

Write the task's prompt so that it tells Claude to investigate the alert in the fire payload, meaning the data sent with that call. The task then pulls the stack trace, correlates it with recent commits in the repository, and opens a draft pull request with a proposed fix and a link back to the alert. On-call reviews that PR.